**Which declined Claude API requests get tried on another model**

Not every unsuccessful Claude API request is passed to a different model. Fallback starts only when the response has status 200 and its stop reason is `refusal`, the form taken when a safety classifier declines. Meeting that condition is necessary but not always sufficient. A developer using server-side fallback can still receive a classifier's refusal that was never retried, because refusals in an excluded category are left alone by that mechanism.